`SCHEMA_VERSION` in the healthcare documents server (anthropics/healthcare) has to be bumped when a column is dropped from the SQLite schema. Dropping a column is a breaking change and forces every user to delete their database. Views and triggers behave differently: they are dropped and recreated on every open, so an edit to one reaches existing databases automatically. The contracts `verify` skill says to verify either kind of schema change by opening the real database read-only afterwards and confirming that this value did not move:

```sql
PRAGMA user_version
```